**`POST /v1/organizations/plugins` in pipeline setup**

`POST /v1/organizations/plugins` creates a plugin from a release pipeline's first build in the Claude Enterprise Plugins API. That build becomes the served version, the one members receive, and the response gives its ID in `latest_version_id`. Keep that ID. To choose a destination, list the organization's manual marketplaces first and pass the chosen ID as `marketplace_id`:

```
GET /v1/organizations/plugin_marketplaces?owner_type=organization&source=manual
```

Leaving `marketplace_id` out places the plugin in the library marketplace.